# Decision guide: carrying state across Claude API requests

Three optional beta Messages API parameters deal with what passes from one request to the next: `compaction`, `context_management` and `container`. All three are among the parameters listed for a request's `params` in the beta Message Batches endpoint, `POST /v1/messages/batches`.

**You want to replace a long conversation with a summary.** Choose `compaction`. Setting it on `POST /v1/messages` makes the call a compaction request. The conversation in `messages` is summarized, and the response contains only the resulting `compaction` block, with `stop_reason` `"compaction"`. Later requests place that block first in `messages`, in place of the messages it summarizes.

**You want to control how Claude manages context over several requests.** Choose `context_management`. One decision it covers is whether function results are cleared.

**You want both.** That combination is not available: `compaction` cannot be combined with `context_management`. Decide for each request which of the two it needs.

**You want to reuse a container across requests.** Choose `container`, a container identifier that you give either as a string or as a `BetaContainerParams` object.

**You want to measure a conversation before compacting it.** Call `POST /v1/messages/count_tokens`. You may leave `compaction` in the body, because the endpoint accepts it, but it has no effect there. The count describes `messages` as you sent them.

| Need | Parameter |
|---|---|
| Summarize the conversation | `compaction` |
| Control clearing of function results | `context_management` |
| Reuse a container | `container` |